**My Claude Sonnet 5.6 message thread returned a plain refusal even though Claude Sonnet 5.5 is in `fallbacks`. No error anywhere. What happened?**

The API may have skipped it. With message threads (beta) on the Claude API, a fallback model is passed over without an error when the API can't rebuild the thread's conversation for it. Claude Sonnet 5.5 might be skipped on a Claude Sonnet 5.6 thread, and Claude Opus 5.5 might be skipped on a Claude Opus 5.6 thread.

If the requested model refuses and no fallback model remains, the refusal is what you receive. To reach a skipped model through fallback, send the full conversation in a request that has no `thread` parameter.